`repo_moved` and `repo_missing` are the two repository-level findings of the `owner-liveness-sweep` action in anthropics/claude-plugins-community, and both have the severity "Reported". `repo_moved` covers a repository whose canonical `nameWithOwner` no longer matches the owner listed in the marketplace, the result of a rename or transfer redirect; its listed URL should be reviewed or refreshed. `repo_missing` covers a repository that no longer resolves because it was deleted or made private.